While reviewing a teammate's pull request for a Windows sales-call app, a tech lead notices that the shutdown code releases the top-level UI object before the video tiles, and he wonders whether the sequence is important. The Custom UI example for the Zoom Meeting SDK in the Zoom plugin (anthropics/knowledge-work-plugins) lists this among its key gotchas: "Destroy order matters". Video elements, the individual tiles, go first. The video container that holds them goes second. The Custom UI manager, which created the container, goes last of the three. The example's cleanup makes these calls in that order:

```cpp
pVideoContainer->DestroyAllVideoElement();
pCustomUIMgr->DestroyVideoContainer(pVideoContainer);
DestroyCustomizedUIMgr(pCustomUIMgr);
```

The container is destroyed through a method on `pCustomUIMgr`, so that call is made while the manager still exists. The teammate's code should be reordered to match.